**Queueing thousands of agent jobs overnight**

*Experienced with the Message Batches API here. We've started building on Claude Managed Agents, and I assumed I could bundle that work into a batch just as I do with ordinary prompts. Where's the option?*

There isn't one: batch processing is not available for Managed Agents. The Message Batches API processes Messages API requests, and that is the API for which batching is offered, with all models, on the Claude API, Claude Platform on AWS, and Claude Models on Google Cloud (Anthropic managed). If part of your workload can be written as independent Messages requests, such as evaluation cases or product descriptions, that part can go to `/v1/messages/batches` and get the 50 percent batch discount. Work that runs on Managed Agents cannot be batched.